Claude has just emitted a `tool_use` block, and the application wants to add an operator instruction before the next step. Slipping it in ahead of the matching `tool_result` gets a 400 error from the Messages API, so the result goes first and the instruction after it. Appending a `user` message directly behind the instruction fails the same way: only an `assistant` turn or the end of `messages` may come next. Both constraints are placement rules for content-carrying mid-conversation system messages, the `role: "system"` entries available on select models.